**Getting JSON or YAML from Claude without prefill**

Developers once forced JSON or YAML by writing the start of the assistant's reply themselves, a technique called prefill. On Claude 4.6 and later models and Claude Mythos Preview, doing that in the last turn returns a 400 error. The first thing to try is a plain instruction: describe the output structure and tell Claude to conform to it. These newer models handle complex schemas reliably that way, and retries help further. A dedicated feature also exists for making responses follow a given schema, and its name is structured outputs.